A single sentence is enough to give @Claude a recurring oncall job in Slack. To catch unanswered alerts, a team can write "Each weekday morning, list alerts in this channel from the last 24 hours that nobody replied to, with a one-line triage each." A similarly brief instruction has the oncall handoff run at every rotation change, with the report posted in a new thread. Such brevity works because the skills supply the detail, as the claude-tag-oncall README says of these example routine prompts.